**Q: Where do I set the model for Claude Code in the desktop app, and am I locked in once I pick?**

The control you want is the model picker. In the Claude desktop app's **Code** tab, look at the row under the prompt box, and you'll find the picker toward the right end. Select a model there when you set up a session, typically after choosing an environment and project folder and before typing your first task.

The choice isn't permanent. You can change the model later from the same model picker. That row also holds the environment selector, which is its first control, and shows your permission mode.